**`startswith("office_agents")` as my Microsoft filter. Good enough?**

No, that prefix also matches Google add-ins. On local sessions in the Claude Enterprise Compliance API, the `product_surface` field names the originating product, and the suffix separates the two families:

| Product | Values |
| --- | --- |
| Claude for Microsoft 365 | `office_agents/excel`, `office_agents/powerpoint`, `office_agents/word`, `office_agents/outlook` |
| Claude add-ins for Google | `office_agents/google_docs`, `office_agents/google_sheets`, `office_agents/google_slides` |

Match the four Microsoft values exactly. Bare `office_agents` means that the app was not recorded, and it can be either family. Nothing else in the response identifies the product, so put those sessions in an unknown-app bucket and do not assume Microsoft 365.